Five tasks mattered most for commercial automation at Vambe: processing payments, updating CRMs, booking appointments, calculating pricing and checking inventory databases. When the Chilean startup compared several AI models during development, Claude consistently came out ahead on these tasks, according to the Claude Platform customer case study. No single model version is given for the test; Sonnet 3.5 is the release that the case study credits with Vambe's breakthrough in executing actions.